`Beta.Agents.New()` is the required first step when a Go program provisions Claude Managed Agents in code, because a session needs an agent that already exists. The agent object is where `Model`, `System` (the system prompt) and `Tools` are set. After creation, `Beta.Sessions.New` refers to the agent by ID. This Anthropic Go SDK fragment of `BetaAgentNewParams` shows the model and system prompt placed on the agent:

```go
Name: "Coding Assistant",
Model: anthropic.BetaManagedAgentsModelConfigParams{
    ID: "claude-opus-5-6",
},
System: anthropic.String("You are a helpful coding assistant."),
```